**Removing the managed `model` key for Claude Desktop's Code tab**

The `model` key in managed settings sets the model that new local sessions in Claude Desktop's Code tab start on. Stopping this takes two steps:

1. Remove `model` from each managed source that sets it, and have users restart Claude Desktop.
2. Have each user pick a model before they send a session's first message, in each folder they use.

Until a user completes the second step, new sessions can still start on the model that was removed.